**Q: I keep seeing "Fable 5.2" and "Mythos 5.2" mentioned side by side. Were they launched together, and what's the headline?**

Yes. Anthropic announced Claude Fable 5.2 and Claude Mythos 5.2 in a single changelog entry on claude.com, titled "Claude Fable 5.2 and Claude Mythos 5.2". The entry positions Claude Fable 5.2 "for your hardest, longest-running technical work" and describes it as up to 30% faster and 20% cheaper than Claude Fable 5.1. Claude Mythos 5.2 is the same model, offered to cyber and life sciences organizations in Anthropic's Cyber and Life Sciences Verification Programs.